**Q: A teammate told me to "just use the probe" on our summarization prompt. What is that, and where are the instructions?**

The probe is a script that ships with the claude-api skill for its `latency-optimize` workflow:

```
shared/latency-optimization/latency_probe.py
```

It times one request shape, such as your summarization call to the Claude API, without running the application around it. The run instructions are in the skill's measuring reference, in the same `shared/latency-optimization/` folder, under the heading "The probe - timing one request shape".

The workflow's ground rules still apply to what it produces. Nothing billed runs without your yes, the current setup is timed beside the change within one run, and timings taken without an eval are labeled "quality not checked".